**`admin` is the only profile I've ever created in the `ant` CLI. With nothing to switch back to, how do I stop it from staying active?**

Log out of everything:

```bash
ant auth logout --all
```

That revokes the tokens on the server and removes every profile and credential, so the admin profile doesn't remain the active one (the profile used by commands that name none).

The cleanup differs for someone who has another profile. They switch back to the one that was active before, for example with `ant profile activate default`. The admin profile then keeps its credential on disk. If it won't be needed for the next admin session, `ant auth logout --profile admin` revokes its tokens on the server and deletes the credential.